**Q: We pass an image by URL and fetch it fresh each turn. Would switching to `file_id` help, and would it cut our token use?**

It helps with stability and does nothing for tokens. On Claude API models with preserved thinking, such as Claude Mythos 5.2, thinking blocks are checked against the earlier conversation. Content whose bytes drift between turns, like a re-fetched URL or a re-encoded upload, can turn into an unintended edit. Referencing it by a Files API `file_id` keeps the bytes the same on every request.

The image still costs the same number of tokens, so `file_id` does not act as a cap on image volume. For that problem, the preferred approach is downscaling at ingestion, before the first request that includes the image.